**Q: Under the valuation multiples I was going to add a "VALUATION STATISTICS" heading above the summary rows. That matches the comps-analysis skill's layout, right?**

It doesn't. Anthropic's comps-analysis skill, found in the market-researcher plugin of the financial-services repository, tells Claude not to add a "VALUATION STATISTICS" header row. One blank row separates the company data from the statistics. The block has the same structure as the one in the operating section of the comparable company analysis: Maximum, 75th percentile, Median, 25th percentile and Minimum for every metric. The operating section's formulas, shown for an example range of B7:B9, are these:

```
- Maximum: =MAX(B7:B9)
- 75th Percentile: =QUARTILE(B7:B9,3)
- Median: =MEDIAN(B7:B9)
- 25th Percentile: =QUARTILE(B7:B9,1)
- Minimum: =MIN(B7:B9)
```